**Q: Our External Storage in the Claude API is already active. I think I can still rename it without waiting for it to be in some other state. True?**

True. Update External Storage works in any status, so active storage can be renamed, and so can storage that is pending configuration, available or draining. External Storage here means a bucket in the organization's own cloud account that has been registered through the Claude API.

```
POST /v1/organizations/external_storage/{external_storage_id}
```

The endpoint does two things with the name: it renames the External Storage, or it clears the name. It is a `POST` to the storage's own path, with the storage's ID in place of `{external_storage_id}`.